Spotty connectivity is normal for a food truck's ordering tablet, so its C# developer wrote a `for` loop that repeats each Claude call after a failure. Before keeping that loop, it helps to know that the Anthropic C# SDK already retries certain errors, including connection errors and timeouts, on its own.

By default the SDK retries up to two times. Together with the first try, that makes three attempts in all. Only retryable errors trigger this behavior; the other retryable cases are 408, 409, 429 and 5xx responses.

If two retries are too few for the truck's routes, the `MaxRetries` property sets a different number:

```csharp
using Anthropic;

AnthropicClient client = new() { MaxRetries = 3 };
```

The value counts retries, so it doesn't include the initial attempt. The same property can be changed for one call through `WithOptions`.